**Q: Okay, the TRES vs DeBank report is finished and a couple of assets are marked Major in red. What do I do next?**

A: The `tres-asset-balance-validation` skill in the TRES Finance plugin for Claude Code suggests drilling down. A Major badge means the TRES and DeBank amounts differ by more than 10%. For any such discrepancy, inspect that specific asset across platforms in TRES Finance to identify which chain is out of sync. The skill also offers a re-run: the report can be rebuilt with fresh data at any time. It treats Minor discrepancies on active LP positions differently, calling them expected because TRES and DeBank snapshot at different times.